After a deploy, a veterinary-clinic inventory agent on `claude-opus-5-6` fails mid-conversation. The on-call engineer sees only the first line of the Claude API error in his dashboard: "The block is bound to a different conversation." He starts comparing entire request logs by hand.

He should read the full message first. The error means a thinking block failed the prefix check: something before it changed, or a thinking block was left out or moved. Where the API can tell, the message goes on to name the change. It can point to `system`, `tools`, the first message or block that differs, missing or new content, or an earlier thinking block that is missing or out of order. The change always sits before the first block the API names, which narrows the search.

That descriptive sentence shouldn't be parsed in code, since its wording can change.